Some organizations need dedicated compute for AI. Others work in a highly regulated industry or fall under strict data sovereignty laws requiring that data be kept on premises. Anthropic says customers across industries want to run the most capable AI models in their own data centers for reasons like these, and it positions Claude via AWS AI Factories as built for such regulated and sovereign workloads.